A logistics analyst named Tomás keeps a dashboard that shows what an agent's built-in tools returned during a run. Some results never appear on it, even though the agent clearly used the tool. His code only looks for one kind of event.

That filter is too narrow. In the beta Managed Agents API on Amazon Bedrock, the result of a built-in tool call can be either a `user.tool_result` event or an `agent.tool_result` event, so a client should handle both. The rule holds for the two endpoints that read a session's events: List Events (`GET /anthropic/v1/sessions/{session_id}/events`) and Stream Events (`GET /anthropic/v1/sessions/{session_id}/events/stream`).

Tomás changes his dashboard so that `user.tool_result` and `agent.tool_result` both count as tool results, in the code that lists past events and in the code that reads the stream.